Elena's tool edits the access sets that Claude uses in her retail chain's Slack, and its log shows only "403" when something fails. She needs finer detail.

The sets are Claude Tag Bundles. Update Bundle (`POST /v1/organizations/claude_tag/bundles/{bundle_id}`, in the Claude API's beta Claude Tag organization API) puts a specific code in `error.details.error_code` in the response body:

- HTTP 400: `bundle_attachment_not_supported`, `bundle_on_call`, `cmek_not_ruled_out`, `cmek_operation_unsupported`
- HTTP 403: `api_key_scope_missing`, `claude_tag_writes_not_enabled`, `compliance_configuration_restricted`, `organization_level_scoped_api_key_required`, `remote_sessions_not_enabled`
- HTTP 409: `slack_channel_set_up_settings_conflict`

Five codes share status 403, so the status alone can't tell them apart. Elena logs `error.details.error_code` next to the status and branches on it. She also keeps a fallback path, because the endpoint can return the Claude API's general HTTP errors as well.